# Decision guide: which tool event should a Managed Agents client send?

The Send Events endpoint of Claude Managed Agents (Claude API, beta), `POST /v1/sessions/{session_id}/events`, takes seven event kinds. Four are not replies to tool calls: `user.message`, `user.interrupt`, `user.define_outcome` and the system message. The remaining three have similar names and different jobs.

| What you have | Event to send | Id field | The id comes from |
|---|---|---|---|
| A permission decision | `user.tool_confirmation` | `tool_use_id` | `agent.tool_use`, `agent.mcp_tool_use` or `agent.custom_tool_use` |
| The output of a custom tool | `user.custom_tool_result` | `custom_tool_use_id` | `agent.custom_tool_use` |
| The output of an agent-toolset tool | `user.tool_result` | `tool_use_id` | `agent.tool_use` |

Each id field holds between 1 and 128 characters.

**Is the agent asking for permission?** When a tool-use event has `evaluated_permission` equal to `ask`, the execution is pending. Send `user.tool_confirmation` with a `result` of `"allow"` or `"deny"`.

**Did you execute a custom tool?** Report back with `user.custom_tool_result`, and note that the field is `custom_tool_use_id`, not `tool_use_id`. Read the id from the `agent.custom_tool_use` event itself. A `session.status_idle` event may repeat it in `stop_reason.event_ids`, though that event can be long delayed or never come.

**Did you execute an agent-toolset tool?** Check the environment first. The `user.tool_result` event is valid only on `self_hosted` environments, where the client rather than the server executes sandbox-routed tools. The client there should execute a call only when its `evaluated_permission` is `allow`, or once a `user.tool_confirmation` has allowed it.